Before a cloud backup provider switches its support queue to Claude, the developer has to fill in a one-page comparison with the current routing method. The draft lists a dozen possible measurements and no order of priority.

Anthropic's example evaluation of ticket routing on the Claude API, which uses `claude-haiku-5-5`, measures two things. Accuracy comes from comparing each predicted intent, or category label, with the actual intent in a test case. Cost per classification is calculated from the input and output tokens reported in `message.usage`. Each metric needs a threshold, and the sample ones are 95 percent accuracy out of 100 tests and a 50 percent average cost reduction across 100 tests compared with the current routing method. The pair isn't a complete list. A team might need to assess Claude on other axes, depending on which factors are important to it.